Priya runs platform operations for a logistics company that builds several tools on Claude. Every quarter she copies the names of her organization's Workspaces into a spreadsheet by hand, and the sheet is always out of date by the time finance asks for it.

The Claude API has an endpoint that can replace that chore. List Workspaces, part of the beta organization API, is called with `GET /v1/organizations/workspaces` and returns the organization's Workspaces as a paginated list, meaning the results arrive one page at a time.

```bash
curl https://api.anthropic.com/v1/organizations/workspaces \
    -H 'anthropic-version: 2026-10-21' \
    -H "Authorization: Bearer $ANTHROPIC_API_KEY"
```

The Workspaces are in the response's `data` array. A default call returns 20 items per page and omits archived Workspaces and the organization's default Workspace, so Priya's script follows further pages and sets `include_archived` or `include_default` when she needs those.